A game studio's build-triage agent needs crash reports from an MCP server that is reachable only on the office network. The agent's sessions already run on the studio's own machines. An engineer is sketching a separate relay application just to answer the agent's requests for crash data.

Claude Managed Agents (beta, header `managed-agents-2026-04-01`) offers a shorter route when sessions run in a self-hosted sandbox. The environment worker can serve custom tools from the sandbox. A custom tool is an operation that the developer defines and Claude requests but does not execute itself. The tools served this way can include ones that wrap an MCP server inside your network.

The studio can define a custom tool such as `crash_report_get` that wraps the internal server and let the environment worker serve it. This option applies to sessions in a self-hosted sandbox.